There is nothing to switch on before Claude reads a German message and returns Korean. The Python SDK call below only names the two languages in its system prompt:

```python
client = anthropic.Anthropic()

message = client.messages.create(
    model="claude-opus-5-6",
    max_tokens=1024,
    system="Translate the user's message from German to Korean. Respond with only the translation.",
    messages=[{"role": "user", "content": "Wo ist der Bahnhof?"}],
)

print(message.content)
```

This works because multilingual support, Claude's handling of many languages, is always on in the Messages API that the call uses. The same always-on status applies to Managed Agents, the other API that offers the capability.